`restart` and `command` are the two inputs that the Claude API's bash tool (`bash_20250124`) can place in `tool_use.input`:

```json
{"restart": true}
```

```json
{"command": "<string>"}
```

The handler, meaning the application code that executes the call, looks for `restart` first. If it is present, the handler resets the shell session and returns a confirmation string. Otherwise it runs `command` and returns stdout and stderr combined. The command string is untrusted model output and should run in an isolated environment.